A file that sits on a user's laptop and is never read by Claude during a session does not get sent to Anthropic, so it cannot be retrieved later. The rule is general: in local sessions, which run on users' machines, any on-device activity that is never transmitted to Anthropic is outside the data available for export. This is one of the stated exclusions of Anthropic's Compliance API.